**From GitHub's JWT to Claude's reply: one CI run in order**

Workload Identity Federation (WIF) lets a GitHub Actions job trade a signed identity token from GitHub for a short-lived Anthropic access token. Following one run from start to finish shows what each piece does.

The run begins with a permission. GitHub issues an OIDC identity token only to jobs that request one, so the workflow declares:

```yaml
permissions:
  id-token: write
  contents: read
```

Next comes the fetch. Before the script starts, a step calls the runner's token-request URL with the audience `https://api.anthropic.com` and saves the JSON Web Token (JWT) to the path held in `ANTHROPIC_IDENTITY_TOKEN_FILE`:

```bash
curl -sS -H "Authorization: Bearer $ACTIONS_ID_TOKEN_REQUEST_TOKEN" \
  "$ACTIONS_ID_TOKEN_REQUEST_URL&audience=https://api.anthropic.com" \
  | jq -r .value > "$ANTHROPIC_IDENTITY_TOKEN_FILE"
```

That JWT is good for roughly 5 minutes from the moment GitHub issues it. The URL that produced it lasts longer: `ACTIONS_ID_TOKEN_REQUEST_URL` works for the whole job, so another token can be requested whenever one is needed.

The third stage happens inside the Anthropic SDK. With the WIF environment variables set on the job, a Python client built with no credentials reads the file and performs the exchange when the first request goes out:

```python
import anthropic

client = anthropic.Anthropic()
message = client.messages.create(
    model="claude-opus-5-6",
    max_tokens=1024,
    messages=[{"role": "user", "content": "Hello, Claude"}],
)
```

When the exchange is accepted, the response carries an `access_token` that begins with `sk-ant-oat01-`, together with `expires_in`, a value counted in seconds. The SDK caches that access token and refreshes it on its own before it expires, so the script contains no exchange logic.